**`cma-server`, the Compose service name**

`cma-server` is the name of the server's service in the Docker Compose stack of self-hosted Claude Managed Agents. Pass it to `docker compose logs -f` after starting the stack to watch the server come up:

```bash
docker compose logs -f cma-server
```

The same name shows up in the line that ends the wait, which contains `msg="cma-server listening"`. When you see it, press Ctrl+C to quit following the log.